**A connector in Claude Code's `/mcp` says `session token rejected`. I re-authorized it on claude.ai twice and nothing changed. What am I missing?**

The connector's own authorization isn't what failed, so repeating it can't clear this state. `session token rejected`, or `claude.ai rejected the session token` in the connector's detail view, means that claude.ai refused the token from your Claude Code login. The login is what needs renewing:

1. Run `/login` in Claude Code to sign in again.
2. Open `/mcp` and reconnect the connector from there.

Do both steps, in that order.